**Moving agent setup out of a wiki page**

An insurance-quote startup documents its Claude Managed Agents setup as a wiki checklist of commands. Nobody can tell when a prompt last changed or who changed it, and the team wants the configuration to have a history like its code.

The recommended flow is `ant apply`, part of Anthropic's `ant` CLI. Each resource becomes one file in the repository, or one directory in the case of a skill, and `ant apply` syncs those definitions to the platform. It covers agents, environments, skills, memory stores, vaults and deployments.

Check the installed version first. The flow needs `ant` 2.18.0 or later, because earlier versions can refuse to apply some agents and deployments.

```sh
ant --version
ant apply agents/summarizer.md environments/cloud.yaml
```

Sessions stay outside this flow: the application creates them per task through the SDK.